**Will any `pg_dump` do for the pre-upgrade backup on Kubernetes?**

*Question:* I've always figured whichever `pg_dump` is on my laptop is fine. Any reason it wouldn't be for upgrading self-hosted Claude Managed Agents on Kubernetes? And where's the database password?

**Answer:** The version matters. Use a `pg_dump` whose major version is the same as your database server's, which is 16 or later. With a mismatch, a restore can fail, and a restore is what a rollback of the upgrade might depend on.

Before you begin, confirm that `pg_dump` can connect to your database from the machine where you run the upgrade. In a default install of self-hosted Claude Managed Agents on Kubernetes, the database password is stored in the Secret named `cma-server-db`.